Scientific documentation and regulatory report generation is the first pilot project recommended in Anthropic's Enterprise AI Transformation Guide for Life Sciences. The guide calls tools that turn research data, study protocols and clinical findings into structured documentation, from regulatory submissions to research reports, an ideal first investment. Its reasoning is that scientific writing accelerates existing workflows without altering scientific judgment and can start with a small team. Done well, the guide says, such a pilot reduces researcher burnout, returns time to actual science, and shows quick ROI.